`response.stop_reason` is the attribute that Python code reads, with the Anthropic SDK, to learn whether a Claude model declined a request. The value `"refusal"` marks a declined request. Inside a loop that tries several models, any other value means this model did not refuse and the loop can end:

```python
if response.stop_reason != "refusal":
    break
```

After a refusal, another Claude model can usually answer the request, which is why the check is followed by a retry on a second model.